Writing up an afternoon outage, the developer of a wedding seating-chart planner reaches the line "data impact." The cloud service holding the company's encryption key had been unreachable for several hours, and the draft says that Anthropic presumably held new records until the key came back.

That line needs correcting. The planner's Claude Platform workspace has a customer-managed key (CMEK): Anthropic encrypts the data with a key that lives in the customer's key management service. When the service can't be reached, older and newer data fare differently. Whatever was already stored is unchanged, although Anthropic can't decrypt it between the key ceasing to work and the service returning. Records that Anthropic can't encrypt during the outage aren't kept.

Restoring access to the key management service is the action to take. CMEK comes through Enterprise Frontier Safeguards, in beta, or Enterprise Data Controls.